Having run `uname -a` for Claude while a `web_fetch` call waits on the Claude API side, an application reports the output like this:

```json
{"role": "user", "content": [{"type": "tool_result", "tool_use_id": "toolu_01PjgRJLbXrXEMZwDNYLnBqk", "content": "Linux demo-host 6.8.0-52-generic x86_64 GNU/Linux"}]}
```

Only the client call is answered, since the server tool needs no reply. Had the response contained several client `tool_use` blocks, each would get its own entry. The message must consist solely of `tool_result` blocks, with no text or other content added.